# How to configure breakout rooms with `BOOption` in the Zoom Windows Meeting SDK

The breakout rooms example in the Zoom plugin, part of Anthropic's knowledge-work-plugins repository on GitHub, configures rooms through the Creator role. That role is exposed as the `IBOCreator` interface, and the meeting host receives it. "BO" in the SDK's names stands for breakout room.

**1. Declare a `BOOption` struct.** The room settings are fields on this one struct.

**2. Set the timer.** `IsBOTimerEnabled` turns it on, `timerDuration` gives its length in minutes, and `IsTimerAutoStopBOEnabled` closes the rooms automatically when time runs out. The `countdown` field controls the warning shown before closing.

**3. Choose participant permissions.** `IsParticipantCanChooseBO` lets people pick their own room. The other two fields in this group are `IsParticipantCanReturnToMainSessionAtAnyTime` and `IsAutoMoveAllAssignedParticipantsEnabled`. Webinars have three fields of their own.

**4. Cap the room size.** Enable `IsUserConfigMaxRoomUserLimitsEnabled` and put the number in `nUserConfigMaxRoomUserLimits`.

**5. Apply the struct.** Pass it to `SetBOOption`, which returns a bool indicating success.

```cpp
BOOption option;

option.IsBOTimerEnabled = true;
option.timerDuration = 15;  // 15 minutes
option.IsTimerAutoStopBOEnabled = true;
option.countdown = BOStopCountdown_Seconds_60;  // 60 second warning

option.IsParticipantCanChooseBO = true;
option.IsParticipantCanReturnToMainSessionAtAnyTime = true;
option.IsAutoMoveAllAssignedParticipantsEnabled = true;

// For webinars
option.IsPanelistCanChooseBO = true;
option.IsAttendeeCanChooseBO = true;
option.IsAttendeeContained = true;

option.IsUserConfigMaxRoomUserLimitsEnabled = true;
option.nUserConfigMaxRoomUserLimits = 10;

bool success = creator->SetBOOption(option);
```

With these values, the rooms run for 15 minutes, give a 60-second warning before closing and hold at most 10 users each. The plugin's function returns early when the `creator` pointer is null, and it prints OK or FAILED according to the returned bool.